In local Code tab sessions of the Claude desktop app, an administrator can have user-added MCP servers checked against the managed allowlist and denylist together, or against the denylist only. Checking both lists is the value `"code"`. Dropping the allowlist check while blocks from `deniedMcpServers` stay in force is the value `"off"`, which must be set in a suitable managed source or Claude Desktop can treat it as `"all"`. Both are values of `desktopMcpServersListScope`, which needs Claude Desktop v6.28899.2 or later.